Every Monday, an office manager at a design studio asks the one developer on staff who is in the company's Anthropic organization. The developer is tired of compiling the answer by hand, and now and then one person's record needs a change too.

A short script using the Anthropic Python SDK's beta resource `client.beta.organization.users` handles both jobs.

```python
users = client.beta.organization.users
users.list()
users.retrieve(user_id)
users.update(user_id, **params)  # params: request fields
```

The Monday roster comes from `list(**params)`, which sends GET /v1/organizations/users and returns `SyncPage[BetaOrganizationUser]`. One person is fetched by ID with `retrieve(user_id)`, which sends GET /v1/organizations/users/{user_id}. A change goes through `update(user_id, **params)`, which uses POST /v1/organizations/users/{user_id}. Both single-user calls return a `BetaOrganizationUser`.